To get explicit standards for evaluating creative work, a creator can start by putting their practice into words. That means stating what they do, stating how they do it, and stating how they work. Those statements then become the basis for standards that a piece of work can be checked against. Claude Academy's "AI Fluency for Creative Work" course calls this movement from articulation to standards the inner loop of Description and Discernment.